`thinking={"type": "adaptive"}` in an Anthropic Python SDK call asks the Claude API for adaptive thinking. On Claude Opus 5+ and Claude Sonnet 5+ the argument states the default, because these models also use adaptive thinking when `thinking` is omitted entirely. Removing the `thinking` line from this request to Claude Opus 5.6 leaves adaptive thinking in effect.

```python
with client.messages.stream(
    model="claude-opus-5-6",
    max_tokens=64000,
    thinking={"type": "adaptive"},
    messages=[{"role": "user", "content": "Review this plan"}]
) as stream:
    for text in stream.text_stream:
        print(text, end="", flush=True)
```